# Decision guide: which way to delete a Cowork project thread

Cowork projects in Claude Desktop have threads when the organization deploys the app with its own model provider and has turned on the project coordinator. Where you delete a thread decides what happens to the files that Claude made in it.

| Where you delete | What happens to the files |
| - | - |
| The thread's menu in the project | They stay with the project, in a folder named after the thread. |
| Anywhere else, such as **Recents** | Files that Claude saved outside your folders are deleted with the thread. The app tells you so first. |
| **Free up space** in Settings | In most cases they are first kept with the project. |

**To keep the files, use the thread's menu in the project.** A file that is already there with the same content isn't added twice, and any other name clash gets a number, such as `costs 2.xlsx`. If the files can't be kept, for example because one is unreadable, the app asks again before deleting them. Some files, such as hidden ones, are renamed, and links to other files are left out. The app reports that after the delete. When one of the thread's files is open in another program, the delete can fail after the files were kept, and that notice doesn't appear.

**To use Free up space, copy what you need first.** It leaves a thread alone if the files can't be kept just then, but it doesn't tell you if some files were left out. While the project coordinator is off or can't run, for example because your organization has turned projects off, it deletes the files with the thread.